**Q: The `injection failed` messages from Claude Tag vary, and one had no connection name. How do I read them?**

This HTTP 502 in federated agent access begins `injection failed ("<connection name>")`. It can stop there or add that the sign-in was refused, that no identity token was issued, or that the connection isn't available in this channel. The name can be missing, for example in a channel where Claude has channel-only access. When no token was issued or the connection isn't available, do what the reason says or check where the connection applies; channels with guests or shared channels have extra conditions. For other reasons, if the connection works in other channels, first check that your rule allows this channel's agent.